**Redirect URI: when to add one and what it risks**

A redirect URI pointing to the developer's authorization server must be registered on the Claude Console OAuth app used for sign-up from a connector (beta). An existing registered URI that already points there is enough. Otherwise the developer adds one on the **Settings** tab and clicks **Save changes**. On a live app, a new redirect URI can start a review, which can limit sign-in to test users.